**Q: How long do finished background subagents hang around in `/tasks`? Some seem to stay, others are just gone.**

It depends on how they ended. In Claude Code's `/tasks` list, a background subagent that completes remains listed for 30 seconds, marked done and sorted below work that's still running. It stays longer if you messaged it. If you have its detail view open when it finishes, that view stays open.

Subagents that fail or that you stop leave the `/tasks` list, which explains the ones that seem to be gone. Don't confuse this with the subagent panel below the prompt input, where the pattern is reversed: successful rows disappear immediately, while failed or stopped rows remain for 30 seconds.